# Worked example: rolling out Claude Code on Amazon Bedrock's Mantle endpoint

A platform engineer was preparing Claude Code 2.1.283 (September 25, 2026) for a team that would reach models through the Claude apps gateway. She had four requirements.

**Reach Mantle.** The team's models were served by Amazon Bedrock's Mantle endpoint. Release 2.1.283 added a `mantle` upstream provider to the Claude apps gateway for that endpoint, so she selected it as the gateway's upstream.

**Keep model versions fixed until tested.** The team wanted to run its own evaluations before adopting a new release. In managed settings she listed the approved versions in `availableModels` and set `availableModelsMatch` to `"exact"`. Each entry then allowed only the version it named, and later releases would remain blocked until listed.

**Choose the starting permission mode.** The release had changed interactive sessions on third-party providers, or with telemetry off, to start in auto mode when no permission mode was configured. Because `permissions.defaultMode` still overrode this, she set it explicitly so that the starting mode was the team's own choice.

**Debug tool calls from traces.** Developers wanted to see in OpenTelemetry what their tools had returned. Version 2.1.283 added the outputs of MCP tools, WebFetch and WebSearch to the `tool.output` span event, on the condition that one variable is set:

```bash
export OTEL_LOG_TOOL_CONTENT=1
```

With the variable set to `1`, those three kinds of output appeared in the `tool.output` event.